A Client ID Metadata Document published by a Model Context Protocol (MCP) client MUST include at least three properties under version 2026-07-28: `client_id`, `client_name` and `redirect_uris`. The client MUST also ensure that the `client_id` value matches the document's URL exactly. For a document hosted at `https://app.example.com/oauth/client-metadata.json`, those three properties look like this:

```json
{
  "client_id": "https://app.example.com/oauth/client-metadata.json",
  "client_name": "Example MCP Client",
  "redirect_uris": ["http://localhost:3000/callback"]
}
```